Beatriz Odhiambo is a technical writer preparing a glossary for new staff at a software consultancy. Engineers keep mentioning two kinds of helper agent, and she needs one clear sentence on how they differ.

The schema of the `anthropic_beta_agents` data source, part of the Anthropic Terraform provider for Claude Managed Agents, draws the line at saving. Inline agents are not saved. Predefined agents are saved agents, each resolved to a specific version.

The distinction appears twice under `items.multiagent.multiagent_20261001`. In `subagents.enabled`, `inline_agents` says whether the agent can define inline agents when it spawns session threads, and `predefined_agents` lists saved agents it can spawn. In `workflows.enabled`, `inline_agents` says whether a workflow run's plan can define inline agents, and `predefined_agents` lists saved agents the plan can use. In both places a predefined entry has `id` (String) and `version` (Number).